The search team at an online retailer heard that the checkout team already taught @Claude how its rotation works. Lena, who runs search, wants the same for her group but worries that she will wipe out what checkout saved.

She won't. The `oncall-init` skill of Anthropic's claude-tag-oncall plugin is run once in each team's monitoring channel, the standing channel where that team's alerts land. It guides the person through setup, checks which tools Claude can reach, learns how that team's oncall works, and adds the team's section to the one oncall memory that every channel reuses. Each run appends that team's part and never overwrites another team's.

Lena types "@Claude set up oncall" in the search monitoring channel. It has to be public: from a private channel the oncall memory is read-only, and setup asks her to move.